**From a YUV frame to a WinForms bitmap**

A C# WinForms app that shows Zoom video consumes events and `Bitmap^` images, while the native Zoom Video SDK produces callbacks and `YUVRawDataI420` frames. The translation between those two forms happens in a C++/CLI wrapper, which performs the YUV→RGB conversion and keeps managed references from native code through `gcroot<T^>`. This division of labor across native, wrapper and C# layers is the WinForms architecture in the Zoom plugin's UI Integration Guide for Zoom Video SDK Windows.